The `max_tokens` parameter of the Claude API sets a hard limit on the length of the generated response. When the response reaches that many tokens, the API cuts it off, perhaps mid-sentence or mid-word, and the result might require post-processing. As a way to reduce latency it is blunt, and it usually fits multiple-choice or short-answer responses where the answer comes right at the beginning. In the Anthropic Python SDK, it is an argument to `client.messages.create`:

```python
max_tokens=1024
```